Web search and web fetch are server-side tools on the Claude API, so they run on Anthropic infrastructure. They serve two needs: information past Claude's training cutoff (news, current events, recent docs) and the content of a specific URL. Claude issues a query or a URL, Anthropic executes the request, and the results come back with citations.